**Q: If I PATCH-style update a Claude Tag domain entry with only new path patterns, will its methods and action get wiped?**

No. In the Claude Tag API (beta, Claude Enterprise organizations only), a domain entry is a Bundle's rule that allows or blocks matching requests. You update one with `POST /domains/{domain_id}` under the Bundle's URL, sending `match`, `action`, or both. Omitted fields keep their stored values, and that applies inside `match` too. This Python SDK call changes only the path patterns:

```python
import anthropic

client = anthropic.Anthropic()

domain = client.beta.organization.claude_tag.bundles.domains.update(
    "apr_01Tk7mWb4XcQ9dF2yLs8Vn3e",
    bundle_id="capp_011CZkZjLP1cWxj5EtMmdgbq",
    match={"path_patterns": ["^/docs/"]},
)
```

The entry's `methods`, `ports`, and `action` stay as they were. Switching between allow and block is the exception: that request must carry `ports`, `methods`, and `path_patterns` together with the new `action`.